**Q: My Claude project is accumulating a lot of documents and I'm wondering about capacity. Is there any feature for holding more knowledge in a project?**

Yes. Claude projects offer a Retrieval Augmented Generation mode, usually shortened to RAG, which allows for expanded project knowledge capacity. That's the feature to look at when your collection of project documents grows large. It's a separate benefit from project caching, which concerns usage limits: documents uploaded to a project are cached, and the cached portions count less against your limits when you reference them again while the cache is still active.